An administrator was halfway through editing a form in the Claude for Government web portal when a notice said she was about to be logged out. Last week a similar notice had offered a button to continue, and this one did not.

The web portal warns before a browser session expires so that unsaved changes are not lost, and the warning depends on which limit is close. When the idle timeout (the limit on inactivity) is near, selecting **Stay signed in** keeps the work going. When the maximum session length set by the agency or organization is near, the warning has no such button, so she needs to save her changes before the session ends. After it ends, she selects **Reload** and signs in, which returns her to the page she was on.